To list, inspect, add, update or delete an emergency service location through the Zoom Phone API, an integration requests the granular OAuth scope that matches the operation. The block shows the five `:master` names in that order, and an `:admin` counterpart exists for every one. The Zoom plugin for Claude, published in anthropics/knowledge-work-plugins, records them in its `oauth` skill under the heading Emergency Service Locations.

```
phone:read:list_emergency_locations:master
phone:read:emergency_location:master
phone:write:emergency_location:master
phone:update:emergency_location:master
phone:delete:emergency_location:master
```